**Diagnosing a gain that does not transfer**

After several rounds of edits to a Claude app, the cases being studied score much better while the held-out cases have not moved. A good first check is how the studied cases were selected. If they were the worst performers at baseline, two effects explain the pattern: fixes were aimed at extreme cases in the tail of the set, and those low scorers would have rebounded on a re-run anyway. The underlying mistake is hand-picking the train slice by baseline score.